A logistics startup has a Claude API agent that quotes shipping rates. Its developer is convinced that caching and a smaller model will fix the slowness, yet the timing logs show most of each task spent waiting on carrier lookups that the agent calls as tools.

A latency idea helps only when it reaches the part of the wait where the time goes. Task time on the Claude API splits approximately into calls times time to first token, output tokens divided by output speed, and everything outside the model, such as tool execution, the network, queues and rate-limit retries. Here the last part dominates, so levers that cut time outside the model matter more.

Given `try caching and a smaller model`, `/claude-api latency-optimize` keeps that as its scope and says whether each fits the code. Because the time lies beyond those ideas, it also mentions another lever, once, after his.